**Force-stop of a work item: call, effect and results (Python)**

A force-stop of a work item, the session's entry in its environment's queue, ends the worker's token for that session on self-hosted Claude Managed Agents. An administrator makes the call with the Python SDK, giving the session ID and the environment ID:

```python
client = Anthropic()

work = client.beta.environments.work.stop(
    "sesn_local_011CZkZAtmR3yMPDzynEDxu7",
    environment_id="env_local_01595EKxaaTTGwwY3kyXdtbs",
    force=True,
)
print(work.state)
```

The printed state should be `stopped`. For a session that has been deleted, the response is a `404` error.